The Sales plugin for Claude Cowork supports the daily work of selling: prospecting, crafting outreach, building deal strategy, prepping for calls, managing a pipeline, and writing personalized messaging that moves deals forward. It comes with `/pipeline-review` and other account-health skills. Those skills are already structured to score a book of business, meaning the set of accounts a seller or team is responsible for, and to flag the ones at risk.